# A conversation before issuing a Claude Tag write key

Priya administers a Claude Enterprise organization. Tomas wants his deployment tool to edit credentials, the stored secrets that let Claude call outside services from Slack, in a Claude Tag Bundle through the beta Claude Tag API.

**Tomas:** I need an Enterprise Admin API key with `write:claude_tag`. My tool only manages the credential for the shipping service.

**Priya:** The scope is wider than your tool. Whoever holds that key can update or delete credentials that my admins added by hand in claude.ai, unless those are read-only. I limit who gets one, so tell me what the tool does.

**Tomas:** It calls the update operation. Usually that rotates the secret, and sometimes it changes the name, hosts or paths. Next week it adds a second host.

**Priya:** Then the tool needs the secret at hand for that call. Adding a host is one of the updates that must include the secret.

**Tomas:** It comes from our secrets manager. Is there anything to do before a plain rotation?

**Priya:** Read the credential first. Look at the hosts and settings, and at the token endpoint if it has one. Your new secret will run under whatever is stored there, and somebody else might have edited it since you last looked.

**Tomas:** Can the tool cover every Bundle?

**Priya:** No. Some Bundles change only in claude.ai, and the one attached by an on-call setup is among them.

**Tomas:** What if another organization wants to reuse the tool?

**Priya:** They should check whether their changes are restricted. Such organizations, including ones that store data outside the US, can't add or update credentials.